`connector_tool.tool_name`, found under `items.resource` in the Anthropic Terraform provider's `anthropic_rbac_role_permissions` data source (public beta), is the published name of the connector tool a permission applies to. If that name contains characters outside `[a-zA-Z0-9_-]`, or collides with a reserved form, the server encodes it into a stable form built from a shortened readable prefix of the name plus a hash. The published name is not recoverable from the encoded value.

```text
{prefix}_{32-hex}
```